**Currency formatting on the close packet P&L sheet**

The P&L sheet in the close packet workbook, produced by the month-end-prep skill of Anthropic's small-business plugin, formats amounts as currency with the business's ISO code. A bare currency symbol is never used. The Close Packet Format Reference gives Claude these number formats as examples:

```
"AUD "#,##0.00
"GBP "#,##0.00
"USD "#,##0.00
```

Negative values are shown in red.